**Custom sampling settings and unmarked output**

An app that sends Claude Haiku 4.5 a `temperature` other than the default might get back text that lacks a mark it would otherwise carry on supported platforms. Setting `top_p` or `top_k` away from the default has the same possible effect, and the caveat applies equally to Claude Sonnet 4.5, Claude Opus 4.5, and Claude Opus 4.6. The mark in question is Anthropic's text watermark, announced for these four models in the Claude Platform release notes on November 16, 2026.